**Where the MCP client sits in the "Claude with Amazon Bedrock" chatbot**

The Model Context Protocol (MCP) client in the chatbot project of the Claude Academy course "Claude with Amazon Bedrock" is contained in the application's own server. From there it communicates in both directions with a separate MCP server. That MCP server has tools that read and update the documents users chat with.